**Where the description of a picture appears in Claude's reply**

Code that already reads Claude's text replies can read the answer to an image question from the same place. When `claude-opus-5-6` was given one illustration and a brief question through the Messages API, it described the sky, birds, mountains, and water in a response that counted 350 output tokens against 1030 input tokens. Those numbers belong to that one sample. The response finished with `stop_reason` set to `end_turn`, and the description arrived in a `text` block of an ordinary assistant message.